**Streaming tool arguments in the Claude API**

Tool use and streaming can be combined in the Claude API. When they are, the application receives updates in real time while Claude writes the arguments for a tool call, and the interface feels more responsive as a result.

A streamed response is a sequence of events running from MessageStart to MessageStop. Ordinary generated text travels in ContentBlockDelta events. Tool arguments bring one more event type that the code has to handle, InputJsonEvent, which has two key properties:

- `partial_json` is a single chunk of JSON, one piece of the tool's arguments.
- `snapshot` is the cumulative JSON assembled from every chunk received up to that point.

Suppose a tool call sets a title of "Vector Storage" and the arguments come in three InputJsonEvent events. Each event's `partial_json` holds only its own fragment, while `snapshot` grows with each event until it contains the full title.

The timing of these events is shaped by the Anthropic API's default behavior, which does not pass along each chunk at the moment Claude produces it. The API instead works through the arguments one top-level key at a time:

1. It holds chunks in a buffer until a top-level key-value pair is complete.
2. It validates that pair against the tool's schema.
3. It releases all the buffered chunks for that pair together.
4. It starts over with the next top-level key.

A tool whose arguments have the top-level keys `abstract` and `meta` therefore produces one group of chunks after the `abstract` value is finished and validated, and a second group after the whole `meta` object is finished and validated.